**After the CLAUDE.md Management plugin audits my repo, what do I actually get back?**

You get a report followed by proposals. The audit is run by the plugin's claude-md-improver skill, which generates a detailed quality report on your repository's CLAUDE.md files, including scores and grades. The evaluation behind that report uses criteria that cover commands, architecture, gotchas and conciseness. Once the report is done, the skill proposes targeted additions based on the gaps it discovered in the files. The CLAUDE.md Management plugin presents proposed changes as diffs and applies them only if you approve.